**Q: How do I go back to an earlier message in Claude Code, and what happens to everything after it?**

Double-tap Esc or run `/rewind`. Either one lets you jump back to any previous message in the Claude Code session and write a new prompt from that point. The messages that came after the chosen point are dropped from the context, so they are no longer part of what the model sees when it generates its next response. Anthropic describes this behavior in "Using Claude Code: session management and 1M context," published April 15, 2026, where rewind is one of several ways to manage the context window.